**Filtering threads by status**

*Only want the running and idle threads of a Managed Agents session. Filter server-side?*

Yes. List Session Threads (`GET /v1/sessions/{session_id}/threads`, Claude API, Managed Agents beta) has an optional `statuses[]` query parameter that returns only threads with one of the statuses you give. The values, of type `BetaManagedAgentsSessionThreadStatus`, are `"running"`, `"idle"`, `"rescheduling"` and `"terminated"`.

To give more than one status, repeat the parameter, once per value. For your case the request path looks like this:

```
/v1/sessions/{session_id}/threads?statuses[]=running&statuses[]=idle
```

A thread is returned if its status matches either value. When you leave `statuses[]` out, the endpoint returns threads of every status, including rescheduling and terminated ones.